**Avoiding repeated font choices in Claude-generated interfaces**

Inter, Roboto, Arial and system fonts count as overused in AI-generated frontends, and banning them alone may leave a model settling on another common pick such as Space Grotesk. A system prompt for Claude Opus 4.5 or Claude Opus 4.6 can address both problems by asking for beautiful, unique, distinctive fonts and adding this instruction:

```text
Vary between light and dark themes, different fonts, different aesthetics. You
still tend to converge on common choices (Space Grotesk, for example) across
generations.
```

Those lines come from Anthropic's sample frontend design prompt, which is wrapped in `<frontend_aesthetics>` tags.